The small JSON file that describes Nadia's client opens fine in her laptop's browser. Still, the company's login service turns her client away as soon as it identifies itself.

Nadia's MCP client uses a URL as its OAuth client ID: the `client_id` is the address of a client metadata document that she hosts. When the authorization server rejects such an ID, two checks apply.

First, the authorization server must be able to fetch the `client_id` URL from its own network. Loading the file on Nadia's laptop says nothing about that. Second, if the authorization server keeps a list of trusted client domains, the list must include the URL's host. For `https://app.example.com/oauth/client-metadata.json`, that host is `app.example.com`. The same checks apply to a URL passed to the MCP Inspector with `--client-metadata-url`.